A sales-tooling developer wants raw sound from Zoom calls for one feature, ready-made text for another, and a place to shut things down when the call is over. He needs to know where each of those arrives.

The `@zoom/rtms` examples in the partner-built Zoom plugin for Claude use three callbacks on the RTMS client. `onAudioData` delivers audio buffers, `onTranscriptData` delivers transcript data, and `onLeave` is where cleanup happens. The two data callbacks share the signature `(buffer, timestamp, metadata)`.

```javascript
client.onAudioData((buffer, timestamp, metadata) => {
  connection.send(buffer);
});

client.onTranscriptData((buffer, timestamp, metadata) => {
  const text = buffer.toString('utf8');
});

client.onLeave(() => {
  connection.finish();
});
```

In this snippet `connection` is a live Deepgram connection. The examples use `onLeave` to close a transcription connection, as with `connection.finish()` for Deepgram or `transcriber.close()` for AssemblyAI, and to clear a timer, as with `clearInterval(summaryInterval)` in the summarization example.